Late on a release day, an indie game developer hits his plan's usage limit in Claude Code with a bug still open. He would rather keep going than stop.

Usage credits fit this case: they let a subscriber continue working past the plan's usage limit. In Claude Code he manages them with a command, once he has signed in with his claude.ai subscription:

```text
/login
/usage-credits
```

The sign-in method matters. `/usage-credits` isn't available with API key authentication, so if he is authenticated with an API key he has to sign in through `/login` with the subscription first. For someone who belongs to an organization, the command can also be missing when that organization can't turn on usage credits.